**Can somebody give me a quick map of the vault methods in the Anthropic Ruby gem? I keep hunting for them under `sessions`.**

Look under `client.beta.vaults`, where the Ruby SDK groups the vault operations of Claude Managed Agents. A vault holds credentials, such as those for MCP servers, that a session attaches by ID. Two calls act on the vault itself, and two act on the credentials inside it:

- `client.beta.vaults.create` makes a vault.
- `client.beta.vaults.archive(vault.id)` archives it.
- `client.beta.vaults.credentials.create` adds a credential to a vault.
- `client.beta.vaults.credentials.update` rotates an existing credential.

The session side refers to a vault through the `vault_ids: [vault.id]` argument of `client.beta.sessions.create`.